# Decision guide: shaping a Claude Code channel

Channels are MCP servers that push outside events, such as webhooks, alerts and chat messages, into a Claude Code session. They are in research preview, and Team and Enterprise organizations must turn them on explicitly. Three questions settle most of the design.

**Does Claude need to send messages back?**
An alert forwarder can stay one-way: it delivers events and Claude acts on them in the session. A chat bridge is two-way, and for that the server exposes a reply tool, an ordinary MCP tool that Claude calls to send a message out over the channel.

**Must the server know that an event was handled?**
If so, plan for a reply tool even when the events are only alerts. Claude Code never acknowledges channel notifications, so confirmation is something you build: keep each event's state in the server and let Claude call the tool to report status.

**Can the events share one line, or must they run side by side?**
Within a single session, events form a queue and are processed in order. Notifications that come in while Claude is busy are handed over together on the next turn, and Claude treats them as a group. For independent streams that need concurrent handling, start a separate Claude Code session for each one.

| Need | Choice |
| :- | :- |
| Forward alerts, no response | One-way channel |
| Converse through a chat platform | Two-way channel with a reply tool |
| Confirm delivery | Server-side event state plus a reply tool |
| Ordered handling of related events | One session |
| Concurrent handling of independent streams | Separate sessions |